**Getting internal plugins noticed**

Claire's tooling team at a biotech company has built a catalog of useful Claude Code plugins, but few engineers read the wiki page announcing them. She would like the terminal itself to point people toward them.

The key for this is `pluginSuggestionMarketplaces`. It names the marketplaces (catalogs of plugins fetched from a git repository, URL, or local path) whose plugins may appear as install suggestions in the terminal. It is a managed setting, so Claire asks the administrator to add the team's marketplace through the policy that every machine in the organization reads. The key governs only these plugin suggestions and has no effect on the built-in tips that Claude Code shows.